**Q: Our company runs three apps on one Zoom account. Each app gets its own API rate limit, doesn't it?**

It does not. According to the rate-limits reference in the Zoom plugin (in Anthropic's knowledge-work-plugins repository), Zoom API rate limits are per-account, not per-app. All users and all apps on the account share them, so your three apps draw on the same allowance, and one heavy app can impact the others. The sharing also applies to upgrades: upgrading the account increases the limits for everyone on it.